**Sorting the Python clients by the header their key uses**

Three outcomes are possible for an API key in the Anthropic Python SDK on API version `2026-10-21`:

- Newly in `Authorization`, alongside what `auth_token` has been using: `Anthropic` and `AsyncAnthropic` (`api_key` or `ANTHROPIC_API_KEY`), and `AnthropicAWS` (`api_key` or `ANTHROPIC_AWS_API_KEY`).
- A bearer token already, with nothing to change: `AnthropicBedrockMantle`.
- Staying in `x-api-key`: `AnthropicFoundry`.

Only the first group sees its header change in the upgrade.